**Ending organization-billed Slack DMs has a side effect every time**

An admin who wants to stop paying for DMs from Slack members with no Claude account has three options, and all three also cut off members who are already using those DMs. Each brings another change: unconnected members lose Claude in channels, connected members lose DMs, or Claude goes quiet in the channels that follow a switch. In that order, the Claude Tag controls are the restriction toggle turned on, **Allow direct messages** turned off, and the workspace's enable or respond switch turned off.